**Q: Our team keeps its leads in Lofty. I heard the Zapier for Real Estate plugin only handles Follow Up Boss. True?**

No. The Zapier for Real Estate plugin, listed in the Claude marketplace, works real estate leads and deals in three named products: Follow Up Boss, kvCORE and Lofty. A team that uses Lofty is therefore covered, and so is one that uses kvCORE. The plugin's listing describes that lead and deal work as finding and updating contacts, adding notes and tasks, texting new leads within minutes and ranking who to call first, among other jobs.